A travel-booking company imports its Claude organization's security records in batches. Its alert for rapid edits by one person fires whenever a batch lands, and it missed a real spree whose last record came late.

A Security posture burst rule over Compliance API Activity Feed activities should window on `created_at`, which measures the person's pace and not the ingestion's:

```sql
type == "org_security_control_attestation_updated"
AND actor.type == "user_actor"
| group by organization_uuid, actor.user_id over a sliding 1 hour of created_at
| where count(distinct id) >= 10
```

The numbers in this pseudocode are examples. The security information and event management (SIEM) system counts over every stored activity, and alerts only for a group holding an activity stored since the rule's last run. A late activity then joins the burst whose other activities were stored earlier.